**For Claude Managed Agents, is inspecting `stop_reason` on the idle event enough to spot a refused turn?**

Inspect `stop_details` as well. In Managed Agents, a refusal (a request declined by a safety classifier) ends the agent's turn, and the session goes idle. The idle event is where you detect it, and the rule covers two fields: treat the turn as refused when either `stop_reason` or `stop_details` has the type `refusal`. One match is sufficient, so combine the two tests with "or", not "and". A handler that reads only `stop_reason` implements half of that rule. Run both checks each time the session goes idle, before you treat the agent's turn as finished work.